After a meeting, Claude Code can pull the action items out of your notes and file one ticket for each, acceptance criteria included. The request is `read @meeting-notes.md and write up the action items, then create a ticket in our issue tracker for each one, with acceptance criteria`. It depends on the issue tracker being connected in one of two ways, either through a claude.ai connector or through an MCP server. Look for it in the prompt library as "Turn a meeting into tickets".